A voice assistant built on Claude can get its spoken input and output from ElevenLabs, which provides speech-to-text for what the user says and text-to-speech for the reply. Developers who want that combination with low latency have a worked example in the Claude Cookbook: the November 2025 recipe "Low latency voice assistant with ElevenLabs."